**Dealing with slow MCP server startup in the Agent SDK**

Slow initialization can keep a Model Context Protocol (MCP) server from connecting in time to an agent built with the Claude Agent SDK. The server logs may show what is delaying it. Pre-warming the server before the agent starts is another option, and so is choosing a lighter-weight server where one exists. These measures sit alongside raising the connection limit itself, which is done with the `MCP_TIMEOUT` environment variable.